**I built a deck from a template and the validator in Anthropic's pptx skill reports failures I didn't cause. Will `--original` silence everything the template brought in?**

Only part of it. File QA in the anthropics/skills pptx skill has two forms:

```bash
python scripts/office/validate.py output.pptx                      # built from scratch
python scripts/office/validate.py output.pptx --original src.pptx  # built from a template
```

The skill says always to pass `--original` for a template-based deck, because a template may contain parts the XSD (the XML schema) rejects, and a real regression can hide among those failures. The flag baselines the schema and slide checks against the template, suppressing errors it already had. The structural checks on relationships, content types and charts ignore `--original` and report template-inherited problems either way, so read those on their own merits.